Composing and sending email through Claude is handled by a group of five tools. Drafts are covered by `create_draft` and `list_drafts`, and outgoing mail is covered by `send_message`, `reply` and `forward`. These writing and sending tools come with the Gmail connector, which links Gmail to Claude and is listed in the Claude marketplace on claude.com.